**If I put `claude: approves` on a rule, Claude reviews the code before approving, doesn't it?**

Not necessarily. Setting `claude: approves` on a rule in a Claude Approvals policy (`.claude/approvals.yml`) means Claude can approve a change that hasn't been reviewed. It is one of the ways a GitHub pull request can end up merging without human review.

To get a review first, write the policy so that Claude approves only when Code Review passes. Code Review is the Claude Ship agent that can review pull requests automatically. For paths where Claude shouldn't approve at all, use `claude: comments`. Claude Approvals is in public beta for Claude organizations on Team and Enterprise plans.